A `<frontend_aesthetics>` block is a short system-prompt directive that steers Claude Sonnet 5 away from the generic look users call "AI slop." Fuller treatment is available in the frontend-design skill in the anthropics/claude-code GitHub repository.

```text
<frontend_aesthetics>
NEVER use generic AI-generated aesthetics like overused font families (Inter, Roboto, Arial, system fonts), cliched color schemes (particularly purple gradients on white or dark backgrounds), predictable layouts and component patterns, and cookie-cutter design that lacks context-specific character. Use unique fonts, cohesive colors and themes, and animations for effects and micro-interactions.
</frontend_aesthetics>
```